`--admin` and `--scope "org:admin"` are two ways for `ant auth login` to request admin rights for Claude Platform's Admin API. `--admin` adds the `org:admin` scope to the scopes that a sign-in already requests. `--scope "org:admin"` takes its place when the sign-in fails with `This organization doesn't allow signing in without an API key`. The token from that fallback can manage the organization but can't call Claude.

```bash
# Standard form
ant auth login --profile admin --admin

# Fallback form
ant auth login --profile admin --scope "org:admin"
```